A developer reading through the Claude for Manufacturing plugin wants to find where one principle comes from: that advice on quoting a job must admit what it was unable to examine.

The bid/no-bid reference of the `customer-inquiry-intake` skill, `reference/bid-no-bid.md`, points to a shared file for it, using this relative path:

```
../../../shared/absent-is-not-zero.md
```

That is the plugin's `shared/absent-is-not-zero.md`. The reference cites it for the rule that a recommendation must name what it could not check. One that stays quiet about a gap is the failure the rule exists to prevent, since it is "confident in exactly the shape of a recommendation that checked everything." The citation follows the two gaps that the reference names, a missing capability profile and missing cost history.